**Who adapts the MCP tunnel Compose files to security requirements**

Fitting a Claude Enterprise MCP tunnel install to your organization's security requirements is your job as the deploying engineer. The steps that create the deployment directory, the `.env` file and `docker-compose.yaml` for Docker Compose give you something to adapt, which is why Anthropic calls the result a reference deployment. An Owner (Owner or Primary Owner) handles the claude.ai steps, while the engineer runs the tunnel stack on the Linux host.